`/ramp`, the semester onboarding skill in the legal-clinic plugin of Anthropic's anthropics/claude-for-legal repository, has students as its audience. Professors don't run it. The supervising professor's command is `/cold-start-interview`, written in full as `/legal-clinic:cold-start-interview`, which sets up the clinic. The onboarding walkthrough then teaches students from what the professor uploaded during that setup.